**Decision guide: can this organization use Enterprise Frontier Safeguards on Claude Platform on AWS?**

Enterprise Frontier Safeguards (EFS) is a beta offering, and several existing arrangements with Anthropic affect whether an organization can take it up. Work through the questions in order.

**Is HIPAA readiness turned on?** If so, this organization can't get EFS.

**Does the company have a Business Associate Agreement (BAA) with Anthropic?** On Claude Platform on AWS, a BAA by itself is no obstacle to EFS. Continue to the next question.

**Does the company have a BAA and also Legacy Zero Data Retention (ZDR)?** This combination changes the route. EFS belongs in a new organization, and you should not confirm that the existing one is free of protected health information (PHI). That applies equally to the Verification Portal and to conversations with your account team.

**Might this organization need HIPAA readiness later?** Access to EFS requires two things: accepted terms, and a record at Anthropic that the organization processes no PHI. That record excludes the organization from HIPAA readiness. It is created by answering the Verification Portal's PHI prompts, or by your Anthropic account team when the portal never raises the question. Workloads with PHI belong in a separate organization that has HIPAA readiness on.

**Do your organizations take part in other Anthropic access programs?** Some of them are incompatible with EFS. Tell your Anthropic account team or Anthropic support which programs each organization uses. The Cyber Verification Program is one that can run alongside EFS.